Halfway through registering an appliance warranty online, a home-services agent hits a failed step and saves only that step's reply. The developer reloads the saved conversation, sends it to `claude-sonnet-5`, and gets a rejection instead of a retry.

The agent uses the browser use tool (`browser_toolset_20260801`) on the Claude Messages API. Each browser action Claude requests is a member `tool_use` block, and every such block from an earlier turn must have a matching `tool_result`. One unanswered call produces an `invalid_request_error` before Claude runs. Calls that the application skipped after a failure count too, so each needs an answer like this:

```json
{
  "type": "tool_result",
  "tool_use_id": "toolu_01FkP8rTz6uYh2mNq4LsXw7v",
  "toolset_name": "browser",
  "is_error": true,
  "content": "Not executed: an earlier action in this turn failed."
}
```

Before resending, the developer can check that each member call in the history has a result with its `tool_use_id`.